**The opening GKE upgrade: scope and target**

The cluster upgrade at the start of the self-hosted Claude Managed Agents move to Agent Sandbox `v1beta1` is conditional. Only clusters running a GKE version earlier than 1.36.3-gke.1767000 need it. Those clusters go to 1.36.3-gke.1767000 or a later version in the 1.36 line, where GKE serves `v1alpha1` and `v1beta1` together. The change is permanent in one respect: GKE can't return to 1.35, the version needed to roll back to release 0.16.0 or earlier.